A DevOps contractor inherits an undocumented nightly job that pulls a company's daily Claude API spending. He is rewriting its HTTP wrapper and needs to know how the job should identify itself. The job calls Get Cost Report (`GET /v1/organizations/cost_report`), part of the legacy Usage and Cost API, and Anthropic's example request for it sends two headers. `Authorization: Bearer $ANTHROPIC_API_KEY` authenticates the call with the API key as a bearer token, and `anthropic-version: 2026-10-21` sets the version header.

```bash
curl -G https://api.anthropic.com/v1/organizations/cost_report \
    -H 'anthropic-version: 2026-10-21' \
    -H "Authorization: Bearer $ANTHROPIC_API_KEY" \
    -d 'starting_at=2024-10-30T23:58:27.427722Z'
```

The `Authorization` line uses double quotes so that the shell expands the `ANTHROPIC_API_KEY` variable. If the contractor were starting from scratch, he would target `GET /v1/organizations/analytics/cost` in the Usage and Cost Analytics API instead.